A project-management assistant lets users connect plugins in the middle of a chat. It announces each new tool by appending a system message to the conversation. The team now wants to send some turns to Claude Sonnet 5 and asks whether that history can go along as it is.

It cannot. Mid-conversation `role: "system"` messages are accepted only by the models listed on Anthropic's Mid-conversation system messages page, and Claude Sonnet 5 is an example of one that isn't listed. The limit extends to what comes with those messages: `tool_addition`, `tool_removal` and `clear_at` aren't accepted on such a model either.

Check each model in the route against that page. For an unlisted model, omit these messages from its Claude API requests, put the instructions and tools still in force in its top-level `system` and `tools`, and retain the messages in the stored history.